Choosing where a Claude Managed Agents session runs decides whether it can use a memory store on Claude Models on Google Cloud (Anthropic managed). A cloud environment supports that use, and a self-hosted sandbox doesn't. Both self-hosted sandboxes and memory stores are offered in beta on the platform, but they can't be combined there, so pick a cloud environment whenever a session depends on memory stores.